On long runs, Farah's literature-review agent starts well and then drifts. After the conversation history has been condensed a few times, the final answer addresses something near the question she asked and not the question itself.

The Claude Cookbook's agentic search harness (Python SDK, Messages API, `claude-sonnet-5-5`) has a measure for this stage. It uses server-side compaction, in which the API condenses a long history, and it restates the original question in the compaction prompt, the instructions that guide that step. Restating the question is how the harness's agent survives compaction, and it is the single biggest lever at high compaction frequency.

Farah should put her question's text into the compaction prompt for each task. It matters all the more because the harness loop drops pre-compaction history from the message list after each turn.